Marisol runs operations for a small furniture importer. Her team keeps orders in one system, shipping records in a database, and customer notes in yet another app, and she wonders whether an AI assistant could work from those systems or whether she would have to copy everything in by hand.

Anthropic's Claude product overview page answers this with connectors, the links through which Claude connects with many tools, databases and applications. The stated purpose is to let Claude do more relevant work. Marisol's practical step is to open the Connectors page and look up each service her company uses, because that page shows whether a given service is available. The overview page says "many" tools, not every tool, so she should check each of her three systems there before planning around them.